**Where Claude Code's git worktree behavior is configured**

Claude Code uses git worktrees when you pass `--worktree`, when a session calls the `EnterWorktree` tool, and for isolated subagents and background sessions. The options that shape how those worktrees are created and managed sit together in one settings object named `worktree`. Inside it, `baseRef` picks the starting ref, `symlinkDirectories` shares folders from the main repository, `sparsePaths` limits the checkout, `bgIsolation` governs background edits, and `location` sets the folder for Desktop SSH sessions only. Nothing is set there until you add it.

```json
{
  "worktree": {
    "symlinkDirectories": ["node_modules"],
    "bgIsolation": "worktree"
  }
}
```